Once a port-forward exposes your self-hosted Claude Managed Agents server at `http://127.0.0.1:8400`, the `ant` CLI needs that address and the server API key. On a new Kubernetes install, the key lives in the namespace `cma-server`, in the Secret `cma-server-keys`. Open a second terminal, leaving the forward running, and export the key as `ANTHROPIC_API_KEY` and the address as `ANTHROPIC_BASE_URL`:

```bash
export ANTHROPIC_API_KEY=$(kubectl -n cma-server get secret cma-server-keys -o jsonpath='{.data.CMA_SERVER__API_KEY}' | base64 -d)
export ANTHROPIC_BASE_URL=http://127.0.0.1:8400
```